**`ANTHROPIC_AUTH_TOKEN` set, `ANTHROPIC_API_KEY` unset**

`ANTHROPIC_AUTH_TOKEN` carries the access token for customer-managed encryption key (CMEK) calls to the Claude Platform Admin API, and that token needs the `org:admin` scope.

```bash
export ANTHROPIC_AUTH_TOKEN="<access-token>"
unset ANTHROPIC_API_KEY
```

With the environment prepared this way, the Python SDK client needs no arguments:

```python
client = anthropic.Anthropic()
```

The `unset` line matters. If both variables have values, the SDK sends the API key, and so does the `ant` CLI.